The `AnthropicAWS` class connects Python code to Claude Platform on AWS. Like the SDK clients for this platform generally, it is platform-specific and in beta.

```python
from anthropic import AnthropicAWS

client = AnthropicAWS()
```

In a migration from Amazon Bedrock, this client stands in for whatever the old integration used. That is `AnthropicBedrockMantle` on `bedrock-mantle`. On `bedrock-runtime` it is `AnthropicBedrock`, or the Bedrock SDK or AWS SDK.